A general counsel's chief of staff hears two words in a planning meeting and cannot tell them apart: one piece watches for events, the other reaches the company's document systems. In Claude for Legal, the first is an agent and the second is a connector.

Agents live in `<plugin>/agents/` and are scheduled or event-driven workflows, such as the renewal watcher, docket watcher and reg-change monitor. They run in the background and deliver results by posting to a channel or writing a file.

Connectors are MCP servers, configured per plugin in a `.mcp.json` file, that wire Claude to the team's data: CLM (contract lifecycle management), DMS (document management), e-discovery, research platforms and productivity tools. To change what a plugin can reach, he looks at `.mcp.json`; to find its background jobs, he looks in `agents/`.